Halfway through describing his company's disputes to a setup interview, an in-house litigator gets pulled into a call with outside counsel. He does not want to lose what he has entered.

The `cold-start-interview` skill of the litigation-legal plugin (GitHub repository anthropics/claude-for-legal) has Claude tell users up front that they can say "pause", "stop" or "let me come back to this" to save progress. When he does, the skill directs Claude to write a partial configuration with this comment at the top:

```
<!-- SETUP PAUSED AT: [section name] — run /litigation-legal:cold-start-interview to resume -->
```

Unanswered fields get `[PENDING]` markers. These are distinct from `[PLACEHOLDER]`, which marks a question the user deliberately chose to skip. To continue later, he runs `/litigation-legal:cold-start-interview` again.